`renew-cert`, a subcommand of the `setup` binary for MCP tunnels on Claude Platform (research preview), signs a replacement server certificate with the certificate authority (CA) that is already stored. The server certificate is the one that the tunnel proxy presents during inner TLS. The subcommand makes no API calls while doing this, and its flag list has no `--api-url`: it accepts only `--output`, `--cert-duration` and `--renew-before`.

```bash
docker compose run --rm setup renew-cert --output=dir:/path
```